`Server is temporarily limiting requests` is a short-lived API throttle that Claude Code, as of v2.1.199, retries automatically with backoff before displaying the error. The retry happens whichever way you authenticate. On versions earlier than v2.1.199 the behavior depended on the sign-in: API key and Enterprise sign-ins retried the throttle, while a session signed in with a claude.ai subscription failed the turn on the first occurrence.